# Decision guide: "Claude Code process exited with code N"

This message is a wrapper error. It's printed by whatever launched Claude Code, such as an IDE extension or an Agent SDK application, and it tells you that the `claude` process underneath ended with a non-zero exit code. Since the code alone doesn't name the failure, the goal is to reach the process's own output.

**Is there text after the exit code?** Read it. The wrapper appends the process's output whenever it captured some. With nothing appended, look in the wrapper's logs.

**Are you in the VS Code extension?** Follow the **Show logs** link that accompanies the error. Extension versions before v2.1.334 labeled it **View output logs**.

**Are you in an Agent SDK application?** Catch the error around your message loop.

**Is the cause still unclear?** Go to a terminal in the same project and run `claude`. The failure usually happens again there, this time with its real error message. To check the installation and configuration, run:

```bash
claude doctor
```

**Is the code `4294967295` on Windows?** The native build can exit this way immediately after finishing a turn. If that happens at a turn boundary while no message is waiting and no background task is running, the VS Code extension ends the session without displaying the error, and your next message picks the conversation back up. Before v2.1.273, the extension displayed the error for that exit at every turn boundary, although nothing had been lost.